Request and credential mistakes on `GET /v1/compliance/organizations/{organization_id}/security_posture` map to three errors, each in the standard Compliance API error body. Adding any query parameter, omitting or misstating `anthropic-version`, or calling while the parent organization has not had the Compliance API enabled produces 400 `invalid_request_error`. Sending no key, an unrecognized key, or something other than a Compliance Access Key or Admin API key produces 401 `authentication_error`. Using a key that may not call this Security posture results endpoint, typically one lacking both `read:compliance_org_data` and `read:org_audit`, produces 403 `permission_error`.